So that a lawyer is the one who decides whether lower-confidence sources are acceptable, Claude is instructed not to patch thin research results on its own. If Westlaw, CourtListener or a firm platform comes back with little or nothing, Claude reports that and halts. It then asks whether to widen the query, switch research tools, run a web search with results tagged `[web search — verify]`, or mark the question unverified and stop. Using web search or model knowledge without asking is barred. The wage-hour-qa skill in Anthropic's employment-legal plugin calls this rule "No silent supplement".